A clinical pharmacist reading about AI chart screening asks a practical question: once software flags a percentage of patients, does anyone actually follow up on individual people?

At the University of Texas Medical Branch (UTMB), Anthropic's customer story reports a concrete step. In the initial wave of review with Qualified Health's platform, built with Claude Sonnet 4.5, dozens of heart failure patients were found to have opportunities for evidence-based improvement in medication management. Cardiologists could then validate each finding and notify the patients' care teams.

The order matters. The platform identifies the opportunity and supplies documentation tracing it to the chart, a cardiologist confirms it, and the care team is told. Those dozens of patients came out of the first-month finding that as many as a third of heart failure patients had opportunities for improved guideline-directed therapy.